**Watching Claude Code cloud sessions from a phone**

Claude Code cloud sessions persist across devices, so a task begun on a laptop can be checked from a phone. For that monitoring, install the Claude mobile app, which comes in iOS and Android versions. You don't have to search for the correct store: claude.ai/mobile opens the one that matches your phone. To get that address as a scannable QR code, type `/mobile` in the Claude Code CLI.